**Q: My advisor says a problem statement should be as narrow and specific as possible. Does the scientific-problem-selection skill in the Bio-Research plugin agree?**

Only in part. Skill 8 (Integration and Synthesis) of that skill asks for a balance between the general and the specific, so pure narrowness misses half of it. A good problem statement, by its account, is clear. It is also general enough to be interesting and to connect to a broad principle, while being specific enough to be distinctive and tractable. A statement cut down so far that it no longer links to any broader principle would fail the test for generality.